**Briefing: results reported by Augment Code with Claude on Google Cloud**

*Subject.* Augment Code is a small, North America-based maker of AI software development tools for teams that handle enterprise systems, including networking platforms, databases and storage infrastructure. It runs Claude on Google Cloud so that enterprises have an AI expert on their own code. The results below come from Anthropic's case study on the company and from Augment's executives.

*Project timeline.* One enterprise customer completed a project in two weeks. That customer's CTO had initially estimated 4-8 months. The figure describes a single customer's project, measured against an estimate.

*Onboarding.* Developer onboarding went from weeks to 1-2 days. Guy Gur-Ari, Augment's Chief Scientist, said, "Tasks that would take weeks for a developer to learn can now be completed in a day or two."

*Scale.* The case study reports that Augment processed millions of lines of code across hundreds of customer codebases.

*Incidents.* Co-founder Scott Dietzen described the tool's value when a system fails at a bad hour: "During a 2:00 AM outage, you can ask our chat about the issue and immediately get oriented toward the solution." The chat is the feature that lets developers ask questions of their codebase. Dietzen added that a developer can trust the answer because the AI understands how all the components interconnect. This is his account of the product, and the case study attaches no number to it.